# Choosing column types for stored Inference hooks prompt frames

Suppose your AI security server, the HTTPS service that gives Anthropic allow or deny verdicts under Inference hooks (Claude Enterprise organizations only), records one row per prompt frame so you can debug its decisions. The prompt frame is the JSON body sent before inference. This table suggests how to map its fields.

| Column | Frame field | Nullable |
| --- | --- | --- |
| frame | `request_id` | no |
| conversation | `session_id` | yes |
| organization | `tenant_id` | yes |
| account | `actor.id` | yes |
| email | `actor.email_address` | yes |
| groups | `actor.groups` | yes |
| model | `model` | yes |

**Identifiers.** All three are opaque, so store them as plain strings. `request_id` identifies the frame and matches the `webhook-id` header. `session_id` identifies the conversation when there is one. Never parse it, and remember that for Claude Code the client asserts it on a best-effort basis.

**User.** `actor.id`, a tagged value like `user_01AbCdEfGhIjKlMnOpQrStUv`, stays the same across requests from one account, which makes it the column to group by. Keep `actor.type` as free text: it is `"user"`, and new values may appear.

**Origin.** Give `source.application` (the Claude product, such as `"claude-ai"`) and `source.client` (the kind of app, such as `"web"`) a column each. `model` holds a public identifier like `"claude-sonnet-4-5"` when available. `messages`, the transcript up to the current model call, is an array and doesn't fit a scalar column.

**Metadata.** Don't derive any required column from `metadata`. It is a reserved map of string keys to string values that arrives empty today. The insert must succeed whether the field is missing, empty or filled with keys you have never seen.